**A plugin that one of our users installed months ago in the Claude tab is suddenly running hooks in their Code sessions. I thought the two tabs kept their plugins separate.**

That changed for third-party (3P) deployments in Claude Desktop v20.12914.0 (2026-12-31). The release brought plugins from marketplaces that users add in the Claude tab to Code sessions on the same computer, and it included ones added before the update. Their hooks and programs run in those Code sessions too, which explains what you saw. Some plugins still stay in the Claude tab alone, so not every one carries over.

As an administrator, you can keep all of them out of Code sessions by limiting marketplaces in Claude Code's managed settings.